**Is there one simple test for deciding whether a feature needs Claude's tool use? Ours lets staff ask things like "where's the latest contract draft?" against a file share.**

Ask whether the task requires something the model can't do from text alone. If it does, tool use fits; if not, leave tools out.

Your feature passes the test. Claude can't look inside a file share by generating text, and calling into existing systems (databases, internal APIs, filesystems) is one of the standard reasons to use tools in the Claude API. Tool use is the bridge between the natural-language request and the system that fulfills it: you specify which operations are available, Claude determines when and how to call them, and your code runs the lookup and returns the result.